**curl call for List Service Accounts**

The Claude API's List Service Accounts endpoint can be called with curl as shown below. It sends a GET request with an `anthropic-version` header and a Bearer credential. Although the shell variable is named `ANTHROPIC_API_KEY`, its value must be an OAuth access token with the `org:admin` scope. An Admin API key placed there is not accepted.

```bash
curl https://api.anthropic.com/v1/organizations/service_accounts \
    -H 'anthropic-version: 2026-10-21' \
    -H "Authorization: Bearer $ANTHROPIC_API_KEY"
```